**We keep a copy of an eligibility list from the Claude API beta. How can we tell whether a newer version has come out?**

Call List Eligibility Lists, a GET on `/v1/user_profiles/eligibility_lists`. It returns the versions of the eligibility list that the `policy` parameter names, with the newest first. Send `limit=1` so that you get only the newest version, then compare its `id` with the `id` of the version you hold. A different `id` means the newest version has changed from yours.

Access is restricted: only platforms that Anthropic has approved for this can call the endpoint.